Sort a test suite's mocks into two groups when upgrading to `anthropic` Python SDK 1.x, which sends requests through the `httpx` fork `httpx2`. The first group patches the `httpx` module and includes `pytest-httpx`, `vcrpy` and `respx`; it requires `httpx2.alias_httpx()` to run early, before those tools or `httpx` are imported. The second group plugs a handler in as the client's transport, taking an `httpx2.Request` and returning an `httpx2.Response`. Changing the import to `httpx2` is all this group needs, as with `httpx2.MockTransport`.

```python
# 0.x
fake = httpx.Client(transport=httpx.MockTransport(handler))

# 1.x
fake = httpx2.Client(transport=httpx2.MockTransport(handler))
```